At a university research office, a reporting coordinator thinks about her data by purpose, such as grant reporting or enrollment forecasts. She wants to see which tables belong to each purpose, and perhaps put something on a dashboard for her director.

For an office on Monte Carlo, the Monte Carlo MCP server in the Claude marketplace has three tools built around use cases: getUseCases, getUseCaseTableSummary and getUseCaseTables. By their names, they retrieve the use cases, a summary of a use case's tables, and the tables themselves. The server also offers createCustomDashboardWidget, named for creating a custom dashboard widget. Monte Carlo's listing, headed "Data & AI observability", says the server gives Claude direct access to the user's observability platform, and the plugin can be added at claude.com/marketplace/plugins/monte-carlo.